The Spend by project report in Claude, part of the project tags beta on Enterprise plans, uses two labels for untagged spend. "Not in a project" covers spend outside any project, including Claude Code sessions with no project set. "No tag value" covers spend in a project that has no value for the selected tag. Projects with no usage in the chosen dates don't appear. Reporting starts when project tags became available to the organization, so earlier dates aren't the full history.